During a maintenance window, Grace watches a runner take its time shutting down and has to decide whether forcing it would lose anything. Until now she has logged in to the host and scanned the process list for her team's snapshot script.

The log of a Claude Code self-hosted runner (public beta on Team and Enterprise plans) answers this directly. When the drain starts, which is the runner's graceful shutdown, the runner logs how many `post-session` lifecycle hooks are still running. It logs the count again on a forced exit. The number lets an operator tell a quiet drain from one that is mid-snapshot.

Grace checks the count before sending another `SIGTERM`, since that signal force-exits a draining runner. If hooks are running she waits, because in the Kubernetes and Docker Compose recipes a forced exit is fatal to them. After any forced exit, the second count shows how many hooks were still running.